A car dealership chat vendor promises a dealer group, in a kickoff email, that Anthropic's sign-off is a formality now that the vendor has flagged the group as qualified. A minute later the dashboard says otherwise, and someone suggests switching the flag off and on.

Marking a customer's user profile as eligible for Enterprise Frontier Safeguards (EFS) leaves the decision with Anthropic. The answer usually arrives within seconds, and Anthropic can decline a customer even after the platform marked them. The Claude Console then shows **Rejected**, and the Claude API returns `programs.efs.status` as `rejected`. The same value appears when a customer is withdrawn.

Toggling the mark won't help, because marking again doesn't change a `rejected` status. The vendor serves the dealer group as a customer without EFS.